The `offline_access` scope comes from OpenID Connect (OIDC), where it gives a client a way to explicitly ask for a refresh token. SEP-2207, the Final Model Context Protocol (MCP) proposal created on 2026-02-04, points out that the scope is not confined to OIDC: any OAuth 2.1 Authorization Server can adopt it for the same purpose. SEP-2207 records the design as accepted, and the current MCP specification governs actual requirements.